`create_before_destroy = true`, set in a service account's `lifecycle` block, matters when a federation rule targets that account and you rename it. The Anthropic Terraform provider replaces a service account on rename, and this setting has Terraform create the new account and update the rule before archiving the old account.

```hcl
lifecycle { create_before_destroy = true }
```

After adding it, turn off deletion protection and apply that alone, change the name and apply, then set `deletion_protection = true` and apply.